# Working memory and deep memory compared

The memory-management skill in Anthropic's productivity plugin, published in the anthropics/knowledge-work-plugins repository on GitHub, splits what Claude knows about a workplace into two tiers. They differ in location, size and purpose.

| | Working memory | Deep memory |
|---|---|---|
| Location | `CLAUDE.md` in the current working directory | `memory/` subdirectory |
| Role | "Hot cache" of common entries | Full knowledge base |
| Size | Lean, about 100 lines | Unlimited scale |

## What working memory holds

`CLAUDE.md` is selective. It lists the top ~30 people the user interacts with most, the ~30 most common acronyms and terms, between 5 and 15 active projects, and the user's preferences. The skill's goal for this file is to cover 90% of daily decoding needs. It describes the file as lean at about 100 lines, while its format guidance sets a target of about 50–80 lines in total and calls for tables to keep entries compact.

## What deep memory holds

The `memory/` directory has four parts. `glossary.md` is the full "decoder ring", `people/` holds complete profiles, `projects/` holds project details, and `context/` covers the company, its teams and its tools.

## How they relate

The glossary is the counterpart of the hot cache. It covers everyone and every term, it is searched when something is absent from `CLAUDE.md`, and it can grow indefinitely. According to the skill, this tiered arrangement is what lets `CLAUDE.md` stay short while `memory/` expands.